**Q: Could someone show me the smallest working Python upload to Claude's file storage, and where I find the ID afterward?**

Call `client.files.upload` from the Claude Files API. You need Anthropic Python SDK 0.124.0 or later, and no beta header.

```python
import anthropic
from pathlib import Path

client = anthropic.Anthropic()

uploaded = client.files.upload(
    file=("report.pdf", open("report.pdf", "rb"), "application/pdf"),
)
# or: client.files.upload(file=Path("report.pdf"))
print(f"File ID: {uploaded.id}")
print(f"Size: {uploaded.size_bytes} bytes")
```

The tuple holds the filename, the content and the content type, while the `Path` version lets the SDK read the file. On the returned object, `uploaded.id` is the file ID, which you supply as `file_id` in Messages API content blocks. `uploaded.size_bytes` gives the size in bytes.